**Just confirming: under EFS, nobody at Anthropic or at our cloud provider reads our prompts?**

Correct, once Enterprise Frontier Safeguards (EFS) is live with your own storage bucket. Anthropic calls this guarantee "No operator human review." Under it, neither Anthropic personnel nor your cloud provider's personnel access your inputs and outputs. The only thing that can access that data is automated safety monitoring, Anthropic's system that looks for patterns of misuse across many requests. The guarantee does not apply before your bucket is live.